**OSC 8 link syntax in Python and Node.js for Claude Code status lines**

An OSC 8 link is text wrapped in escape codes that make it clickable in Claude Code's status line, the bottom bar that displays what your script prints. Python status line scripts can write it as an f-string using `\033` and `\a`:

```python
link = f"\033]8;;{remote}\a{repo_name}\033]8;;\a"
```

Node.js scripts can write it as a template literal using `\x1b` and `\x07`:

```javascript
const link = `\x1b]8;;${remote}\x07${repoName}\x1b]8;;\x07`;
```

In both, `remote` holds the URL and the second variable holds the visible repository name.